Jonas freelances for six clients and wants Claude to answer in the same terse, reviewer-like voice in all of their repositories. Copying a block of instructions into each project has already left him with six slightly different versions.

An output style solves this for Claude Code and for agents built on the Claude Agent SDK. Output styles are stored as files, can be reused across projects, and are managed through the CLI and by editing those files. A style has either user or project scope, and it can go under version control. A style becomes active through `/config` or settings.

Output styles add instructions, and they can also omit the coding instructions, which CLAUDE.md and `append` cannot do because those are additions only. The tool guidance and built-in safety instructions of the `claude_code` preset, Claude Code's own system prompt, remain intact.